Step 4 of the dedupe command (`.claude/commands/dedupe.md`, anthropics/claude-code repository) is a filtering pass. Claude feeds the results of earlier steps into another agent so that it can filter out false positives. The command defines these as issues "that are likely not actually duplicates of the original issue." If the filter leaves no duplicates remaining, Claude is told not to proceed, so the final posting step is not reached.